**The `bedrock-runtime` SDK client, by language**

The SDK client for `bedrock-runtime` (Claude on Amazon Bedrock) is `AnthropicBedrock`, with these equivalents:

- C#: `AnthropicBedrockClient`
- Go: `bedrock.WithLoadDefaultConfig()`
- Java: `BedrockBackend`
- PHP: `Bedrock\Client`
- Ruby: `Anthropic::BedrockClient`
- Rust: `bedrock::Client`

Its latest version accepts a user profile ID, which attributes a request to an end customer, just as the `bedrock-mantle` client does (in Python, through `user_profile_id`). With an earlier version, requests stay unattributed unless you add the ID yourself. Some models need an earlier SDK version, so check which ones before you upgrade.